**Terse one: what did Workspaces in Anthropic's Developer Console let you do when they launched?**

Four things. Workspaces were added to the Developer Console on September 10, 2024, and allowed you to:

- set custom spend or rate limits
- group API keys
- track usage by project
- control access with user roles

As an example, a company with a search prototype and a support tool could use Workspaces to group each project's API keys, give the prototype a custom spend limit, see how much each project used, and rely on user roles to decide who had access. Limits covered either spend or request rates, so Workspaces addressed cost control as well as organization.